The front end of a financial-research assistant has a "Show reasoning" panel, and it stays empty. The assistant runs on Claude Managed Agents, and its developer sees `agent.thinking` events arriving in the session's event stream but cannot find any text inside them. He suspects a missing setting.

The events are behaving as designed. Extended thinking is on by default in Managed Agents sessions, so he does not need to switch it on. The `agent.thinking` events signal thinking progress, and they carry no thinking content.

That makes them suitable for a progress cue instead of a transcript. He can drop the reasoning panel and show an indicator such as "Thinking…" when an `agent.thinking` event arrives, so analysts know the agent is still working on their question.